**Failing a silent stream after one minute in place of five (Python)**

A chat interface may prefer to give up on a Claude API stream after 60 seconds of silence, well before the Anthropic Python SDK's default of 5 minutes with no data. Changing the client-wide setting would alter the limit for non-streaming calls too, so the value belongs on the streaming request:

```python
stream = client.with_options(timeout=60.0).messages.create(
    max_tokens=1024,
    messages=[{"role": "user", "content": "Hello, Claude"}],
    model="claude-opus-5-6",
    stream=True,
)
```

The mechanism is the `timeout` argument of `with_options()`, which also accepts `None` to mean no limit.